The bug ticket at a music-licensing catalog company said: "Notified about a label's approval, fetched the record, nothing different." The Go developer assigned to it spent a morning hunting for a stale cache that didn't exist.

This is expected behavior for a platform that offers Enterprise Frontier Safeguards (EFS) on Claude Platform. The `user_profile.program_status_updated` webhook event means that a customer's EFS status might have changed, not that it did. One can arrive with no visible difference in `programs.efs`, which Go and C# spell `Programs.Efs`.

Anthropic sends the event, for example, when it approves a customer, when it withdraws that approval, when a feature turns `inactive`, or after the platform ends EFS for a customer. Those are examples, not a complete list. The handler should retrieve the profile with `GET /v1/user_profiles/{id}`, compare `Programs.Efs` with its stored copy, and treat a match as normal.